**Q: When my Zoom Meeting SDK app asks to control a remote camera, I assume the result is just approved or declined, so two branches cover it?**

There are three. The outcome of your own request arrives in `onCameraControlRequestResult`, a callback of `IMeetingVideoCtrlEvent` that receives a user ID and a `CameraControlRequestResult`. The Zoom plugin's Windows Meeting SDK guide handles these values: `CameraControlRequestResult_Approve` means the camera can now be controlled, `CameraControlRequestResult_Decline` means the request was declined, and `CameraControlRequestResult_Revoke` means your control was revoked.

```cpp
void onCameraControlRequestResult(
    unsigned int userId,
    CameraControlRequestResult result) override
{
    switch (result) {
        case CameraControlRequestResult_Approve:
            // Can now control camera
            break;
        case CameraControlRequestResult_Decline:
            // Our request was declined
            break;
        case CameraControlRequestResult_Revoke:
            // Our control was revoked
            break;
    }
}
```